# Timeline: the first minutes of a Docker Compose maintenance window

This timeline follows an operator upgrading self-hosted Claude Managed Agents on Docker Compose to 0.20.0. The clock times are illustrative, and the order is what matters. The window begins when running work is stopped. Sandboxes have to stop while the server is still up, or they lose any memory store files that they haven't saved.

**22:00. Clients go quiet.** The operator stops clients from sending messages. In a second terminal that points to the self-hosted server, she checks for active sessions:

```bash
ant beta:sessions list --status running
```

**22:06. One session remains.** She keeps rerunning the command. One session doesn't finish, so she interrupts the agent, and the list comes back empty.

**22:08. Outside workers.** This team runs workers outside the Compose stack. She stops each of their sessions gracefully, sending the requests to her own server and not to `api.anthropic.com`. She moves on when no work item is `stopping`.

**22:11. A deliberate pause.** Idle sandboxes need time to save their memory store files. The wait is 1 minute longer than `CMA_SANDBOX_MAX_IDLE` in the old `.env`. Her stack uses the default, so she waits 2 minutes.

**22:13. Sandboxes stop.** Back in the first terminal, in the old Compose directory, she runs:

```bash
docker compose stop sandbox
```

A stack with the egress gateway would add `cma-egress` to that command.

**22:14. Everything else stays up.** She leaves the remaining services running, because the backup that comes next needs the stack's database.